Set Workspace Rate Limits, a beta organization endpoint of the Claude API, performs a partial update of a workspace's rate-limit overrides. It changes only the limiter types that the request names in its `limits` array. Any limiter type left out of the array keeps its current value. The following body touches `fast_itpmca` and nothing else in the group:

```json
{"limits": [{"type": "fast_itpmca", "value": 0}]}
```